**How to clean up an agent's files before moving to Claude Fable 5.2**

Prompts and harnesses built for older models deserve a review during migration. Anthropic's tests on Claude Fable 5.2 found that some instructions and interventions meant for earlier models made runs more expensive, produced side effects, or simply did nothing anymore. These steps cover the instruction files and the text that an agent sees.

1. **Find every line that asks for delegation.** Standing instructions to hand work to subagents (secondary agents that the model starts through a tool) can live in the system prompt, in skills, and in agent files. Read all three before you migrate. If Claude Fable 5.2 delegates too much in your tests, take out the lines that you no longer need.

2. **Go through memory, notes, and instruction files.** Cautions gather in these places over time, and the model may have authored some of them. Delete each caution whose reason has expired. Rewrite each absolute rule so that it states its scope and its reason.

3. **Restart a stuck system if needed.** When a system is already stuck, consider starting it again with trimmed memory and notes.

4. **Try your tasks with no visible token budget.** Some harnesses write the task's token budget and the remaining amount into the prompt. Claude Fable 5.2 spends differently depending on the size of that number. On coding tasks at `high` and `xhigh` effort, Anthropic removed a large budget and saw lower cost with equivalent performance.

Step 4 concerns prompt text only. The Claude API also has task budgets, a beta feature, and that feature was outside the testing.